Cloud sandboxes are the Anthropic-hosted execution environment of Claude Managed Agents. Each one is an isolated Linux container, and it runs on infrastructure that Anthropic manages. A session's tools and code run inside it. They differ from self-hosted sandboxes, which run the agent's tool calls on your own infrastructure.